**Stopping Claude Code from overwriting read-only files**

A read-only file can be protected from a silent overwrite by Claude Code's Edit, Write and NotebookEdit tools. In the mode that provides this, each of those tools fails on such a file and reports a `p4 edit` hint. The behavior is opt-in: it applies only when the environment variable `CLAUDE_CODE_PERFORCE_MODE`, added in Claude Code 2.1.98, is set.